**Turns out the AWS account we want for Bedrock ZDR is already tied to a different Anthropic organization. Dead end?**

It depends on where your user profiles live, meaning the profiles whose IDs you send on end customers' requests. If the other organization holds them, request access in AWS again and have the admin sign in to that organization in the Verification Portal this time. If it doesn't hold them, contact your Anthropic account team, since you can't unlink an AWS account yourself.

The account team is also the place to go for another snag at this step of the zero data retention (ZDR) setup on Amazon Bedrock: a portal that doesn't show the **Platform Zero Data Retention terms**.